High, Medium or Low: every trend identified in a market report from Anthropic's research-agent demo is supposed to carry one of these three labels. The rating applies trend by trend, so a report that names several trends includes a label for each of them. It is called the "Trend Confidence Score", and the `/market-trends` slash command in the GitHub repository anthropics/claude-agent-sdk-demos asks for it as part of its output format.